If the Anthropic SDK or the `ant` CLI isn't picking up your signed-in credentials for the Claude API, check whether `ANTHROPIC_API_KEY` is set in the environment. Automatic use of the sign-in holds only while that variable is absent. When it isn't set, both tools rely on the credentials obtained through the browser sign-in that this command starts:

```bash
ant auth login
```